Claude's Plugins page includes a search feature, an Add option and four tabs labeled all, connectors, skills and other. These controls support the page's job of letting users locate, add and manage what they add to Claude. The layout was shown in the claude.com changelog entry that announced the page's rollout to Team plans, ahead of Enterprise plans.